**Q: How do I decide whether a failed eval is even a prompt problem? I review pull requests on a Claude app, and every failure gets answered with a prompt edit.**

Look at which success criterion the eval measures, and ask whether prompting controls it. An eval here is an empirical test of your Claude application against a success criterion, and not every criterion or failing eval is best solved by prompt engineering. Anthropic's prompt engineering guide says so directly and keeps its focus on success criteria that are controllable through the prompt.

Latency and cost are the examples Anthropic gives: choosing a different model can sometimes improve them more easily than changing the prompt. If the failing criterion is one that prompting does control, a prompt edit is reasonable, and the techniques are on the "Prompting best practices" page.